**Timing reference: what not to assume about order in a session with async tools**

Claude Managed Agents offers async tools in beta under the `managed-agents-2026-04-01` header. While the agent's scripts and tool calls remain open, a client can message the agent, request reports, end work early and reconnect. Several of these actions have looser timing than a strict turn-by-turn exchange.

| Assumption | What actually holds |
|---|---|
| A message must wait for an idle session. | A `user.message` event can be sent while calls are open. The API takes it at `requires_action` too, and rejects it only in a few cases. |
| The agent answers as soon as the message arrives. | It can respond before its scripts end or read the message later, and the reply might follow a script's output. |
| All agent text shows up as an event. | Text from a response that also starts a script or a wait might have no `agent.message` event. A message that asks for a report improves the odds of getting one. |
| A system message sent with a result applies after the output is read. | A `system.message` sent with a call's result can take effect first, before the agent reads the script's output. |
| Events become readable in sequence. | An event can become readable after one that follows it, so on reconnect list the threads and read each thread's events from the start. |

Consider a user who asks for status during a long build. The client sends the question right away, and the interface allows for an answer that comes late or doesn't arrive as an `agent.message` event.